Legacy ZDR and the Platform Zero Data Retention terms are separate requirements on Claude Platform, and accepting the terms doesn't stand in for the first. If a company lacks Legacy ZDR (zero data retention), its workspaces have standard data retention, and acceptance alone leaves that setting as it is. The company should ask its Anthropic account team about getting Legacy ZDR before it separates eligible end customers' traffic from other traffic.